**I'm the developer who'll actually be using our Anthropic verification program. Can I manage the grant in the Claude Console, or at least look at it?**

Only if you hold the organization Admin role. In the Claude Console, a grant is what Anthropic issues to an organization approved for a program such as the Cyber Verification Program, and organization Admins are the only people who can view or manage grants. Other roles have no read-only view either. If you aren't an Admin, ask one of your organization's Admins to check the program and set up access for the workspace you use.